Every person in a marketing department now had a personal AI assistant, yet the department head noticed launches were not shipping any sooner. Drafts appeared in minutes and then sat waiting.

Arnab Bose, Asana's Chief Product Officer, described this pattern in Anthropic's Q&A on Asana AI Teammates. He said the industry defaulted to individual-first AI because it is the easiest problem to solve technically, while coordination is what breaks at enterprise scale. In his words, "AI actually increases the coordination tax." A marketing manager can draft a brief in five minutes with an AI agent but still hits bottlenecks in rounds of reviews and in syncing with a launch timeline that multiple teams depend on. When each person's assistant works independently, Bose said, the result is more fragmentation, not less.